**My setup script creates an agent and then needs to look it up again a few lines later. What's the clean way to carry the ID forward?**

Capture it at creation time with two global flags of the `ant` CLI for the Claude API. `--transform id` selects the `id` field from the response, and `--raw-output` prints the string without its JSON quotes, ready for a shell variable.

```bash
AGENT_ID=$(ant beta:agents create \
  --name "My Agent" \
  --model '{id: claude-opus-5-6}' \
  --transform id --raw-output)

ant beta:agents retrieve --agent-id "$AGENT_ID"
```

Agents are a beta resource under the `beta:` prefix. If a `--transform` expression matches nothing in the response body, the command exits with code 1 and prints nothing to stdout, but the agent is still created because the request was already sent.